The `cold-start-interview` skill belongs to the law-student plugin in Anthropic's claude-for-legal GitHub repository. It is an about-you interview combined with a materials intake. The interview covers the student's classes, bar jurisdiction and learning style, which it frames as drill-me versus explain-to-me. The intake gathers study materials: past outlines, graded essays, old exams, MBE sets, syllabi and papers.